Marta built a desktop video viewer on Windows, where she handed the Zoom Video SDK a window and remote participants simply appeared in it. Now she is porting the app to Linux kiosks and cannot find the call that draws video for her.

That call does not exist on Linux. The Linux Video SDK guide in the Zoom plugin, kept in the partner-built folder of Anthropic's knowledge-work-plugins repository, marks it as critical that the Linux SDK has no Canvas API, the built-in rendering in which the SDK draws video itself. The only rendering option on Linux is the Raw Data Pipe, which delivers uncompressed YUV420 frames. Marta must subscribe to the pipe, convert each frame to RGB, and render it herself, for example with Qt, GTK, SDL or OpenGL.